**My MCP server won't connect as a Claude connector. Is there an order I should debug in before I bother Anthropic?**

Yes. Anthropic's diagnostic checklist for MCP connectors follows the sequence in which Claude meets each possible failure while connecting, and connector developers should work through it before filing an issue. There are seven steps:

1. Public DNS resolution
2. Public reachability
3. No redirect to a different host
4. No block by a web application firewall (WAF)
5. OAuth discovery metadata
6. The cross-host hint, which applies when the authorization server lives on a different host than the MCP server
7. Collecting the `ofid_` reference ID from the error

If no check turns up the cause, the reference ID from step 7 is what you include when you report the connection or sign-in failure.